**Decision guide: who approves changes, and where state lives, in `merchant_agent_sdk`**

In Anthropic's anthropics/commerce-agents repository, every merchant write is staged until a person approves it. The `merchant_agent_sdk` package, which runs the merchant agent on the Claude Agent SDK, offers several ways to supply that approval.

**If a person sits at the bundled console**, run `main.py` interactively. The console acts as approval host and asks `y/N` for each staged change after every turn. Only a change approved there lets `apply_change` succeed.

**If approval should happen in the conversation itself**, add `--no-host-approval`. It sets `require_host_approval=False`, and an approval typed into the chat then applies the change.

**If the run is a single message**, use `--once`, knowing that it has no prompt to ask on. Whatever it stages stays staged.

**If your application has its own approval surface**, work through the toolset that `make_options` returns:

```python
for change in toolset.pending_host_approvals():
    if operator_approved(change):
        toolset.host_approve(change.change_id)
        ...
        toolset.host_clear(change.change_id)
```

The loop visits staged changes that have no mark yet, and `operator_approved` is a stand-in for your own check. Between the two toolset calls, ask the agent to apply the change, and clear the mark once that turn returns. Pass `operator` to `make_options` to set what the backend stamps on the changes the conversation stages.

**If memory must be durable**, the default toolset will not do alone. It holds the session's provenance state, the approval marks and an in-memory `MemoryStore`. A host with durable memory constructs `MerchantToolset(memory_store=...)` itself and builds the options the way `agent.py` does.